**Q: Does `bypassPermissions` in the Claude Agent SDK switch off my deny rules and hooks?**

It doesn't. When Claude requests a tool, Claude Code evaluates hooks, deny rules, and any `ask` rules that apply before it reaches the permission mode step, so each of them can still block a tool in `bypassPermissions` mode. Hooks keep executing and can deny an operation. A matching deny rule denies the call. An `ask` rule that applies sends the call to your `canUseTool` callback, the function that handles approvals, for confirmation.

The cross-session messaging safeguards also remain in force in this mode. These controls don't remove the risk: Claude has full system access under `bypassPermissions`, so keep it to controlled environments where you trust all possible operations.